A release manager's automation has stopped with an ID for a question that an MCP server asked mid-call. She needs to know how to say yes, say no, or back out.

Such a question is an elicitation. The experimental `mcpdo` client from `@modelcontextprotocol/inspector` parks it on its daemon when run from a script or agent, and `elicitation/respond` answers it:

```bash
mcpdo elicitation/respond <elicitationId> approved:=true   # form fields as key:=value or JSON
mcpdo elicitation/respond <elicitationId> --done           # URL mode: I finished
mcpdo elicitation/respond <elicitationId> --decline        # form mode only
mcpdo elicitation/respond <elicitationId> --cancel         # either mode
```

The right choice depends on the mode. A form-mode question takes field values or `--decline`. A URL-mode question gives her a URL, and `--done` reports that she finished there. `--cancel` works for both. `mcpdo` never auto-accepts a URL-mode elicitation, so it waits for an explicit response.